Two developers at a furniture retailer disagree about when a Claude model stops working. One builds the assembly-help chatbot on Claude Models on Google Cloud (Google managed), the other builds an internal search tool on the Claude API, and each has a different date written down.

Both can be right. Claude Models on Google Cloud (Google managed) and Amazon Bedrock (`bedrock-mantle` and `bedrock-runtime`) are partner-operated platforms, and they set their own retirement schedules. A model's lifecycle status and its dates can therefore differ from those on the Claude API. Claude Sonnet 4.5, for example, was retired on Anthropic-operated platforms on November 30, 2026, yet is available as a deprecated model on Amazon Bedrock (`bedrock-runtime`).

The chatbot developer should take status and dates from the model table for Claude Models on Google Cloud (Google managed). The search-tool developer should use the dates on Anthropic's model deprecations page.